**Claude Code input counts versus the GenAI semantic conventions**

The OpenTelemetry GenAI semantic conventions recommend that an input token total include prompt cache reads and writes. Some input counts that Claude Code exports measure something narrower, because they omit all tokens read from or written to the cache. Those counts are the `"input"` type on the `claude_code.token.usage` metric and the `input_tokens` attribute, which appears on both the `api_request` event and the `claude_code.llm_request` span.